# Troubleshooting: a mod's message style is missing in the Desktop app's Code tab

**Symptom.** A Claude Code mod (a plugin whose JavaScript hooks change the interface) passes a `style` object to `$.theme.set`, but all or part of it doesn't appear. Message styles need Claude Code v2.1.329 or later in the Claude Desktop app's Code tab, and the terminal, the VS Code extension and the mobile app show messages without them. Once you know that the mod loaded, check these causes.

**The call was rejected.** Catch the error and write it to the transcript:

```javascript
try {
  await $.theme.set({ style })
} catch (error) {
  $.ui.log(error.message)
}
```

A message containing `theme.set does not know the attribute "style"` calls for updating Claude Code in the app that shows the error. A message naming a property, like `style.Text.fontSize is a number of points, 11 to 28`, calls for changing that property's value.

**Another call replaced the theme.** Any mod in the session that calls `$.theme.clear()`, or calls `$.theme.set` without your `style`, removes the style. Send your whole theme in one call and turn off other mods that set a theme.

**A backdrop is set.** Over a backdrop, text color shows only on a solid or nearly solid background. Give `UserMessage`, `AssistantMessage` and `ToolUse` a solid `backgroundColor` wherever their text is colored, even if the color comes from `Text` or `Heading`.

**Accessibility settings are on.** Higher contrast, in the app or the operating system, shows messages unstyled. An accessibility font such as OpenDyslexic stays in place of the mod's font. Turn these off to see the whole style.

**A prompt is open.** A new style waits while a permission prompt or a question from Claude is on screen. Answer it and the style appears.